**Q: Where does the label list come from in the Cookbook's Claude ticket classifier? And what are X_test and y_test?**

The labels come from the training data. In the Claude Cookbook guide "Classification with Claude" (May 19, 2024), the Python code collects the unique values of the training DataFrame's `label` column, which holds the insurance support ticket categories. It then splits the 68 test examples into two parallel lists: `X_test` holds the ticket texts and `y_test` holds the expected labels.

```python
labels = list(set(train_df["label"].unique()))

X_test = [example["text"] for example in data["test"]]
y_test = [example["label"] for example in data["test"]]
print(len(X_test), len(y_test))  # 68 68
```

Here `train_df` is the pandas DataFrame read from `./data/train.tsv`, and `data["test"]` is the list of `{"text", "label"}` dictionaries built from `./data/test.tsv`.